The security baseline in the Zoom plugin's Flutter setup guide sets three rules for Zoom Video SDK apps. The SDK secret must never be embedded in the app bundle. Session tokens should be short-lived and issued server-side. All session join parameters should be validated before the SDK call is made. The Zoom plugin is a partner-built Claude plugin in Anthropic's knowledge-work-plugins GitHub repository.